Early in a chat, a business development rep explained his product and target buyers to Claude. He now requests call prep and would rather not repeat himself.

The my-company-context.md reference in the Common Room plugin, from Anthropic's knowledge-work-plugins repository, tells Claude to check whether the user has already described their product, ideal customer profile (ICP) or value proposition in the current conversation. His earlier explanation counts as that session context.

Claude is to ask directly only if company context isn't available from the `Me` object, the Common Room lookup, web search or the session. Even then, the question comes once per session, in these words: "To tailor my recommendations, can you briefly describe what your company does and who your ideal customers are?"